**Our dashboard needs a "who signed off, and when" column for security control attestations. Which Compliance API fields give me that?**

Use `actor` and `created_at` on the Security posture activity (`org_security_control_attestation_updated`). An attestation is a person's recorded statement about a security control. When `action` is `attested` and the actor's type is `user_actor`, the actor is the person who attested, identified by `user_id` and `email_address`. In that case `created_at` is the time they attested.

```json
{
  "created_at": "2026-10-20T15:04:00.220114Z",
  "actor": {
    "type": "user_actor",
    "email_address": "priya@example.com",
    "user_id": "user_01WxYzAbCdEfGhJkMnPqRsTu",
    "ip_address": "192.0.2.34",
    "user_agent": "Mozilla/5.0..."
  },
  "action": "attested"
}
```

In this excerpt, priya@example.com attested on October 20, 2026 at 15:04 UTC. The actor object also shows `ip_address` and `user_agent`.